Pressmaster shortened corporate publishing timelines for executive thought leadership from one to two months to same-day turnaround, according to Anthropic's case study. Marketing teams use the Claude-based platform to interview leadership, generate a first draft and send it for approval in the same motion. The case study describes this as fast enough to respond to policy changes, market shifts and industry developments as they happen.